A Claude Code plugin author who wants to see how a slash command looks in the legacy `commands/*.md` layout can study a sample kept for that purpose. The sample shows the command's structure, with settings at the top and Markdown instructions below, and it lists the frontmatter options that commands support. Its heading is "Example Command (Legacy `commands/` Format)". It belongs to example-plugin in the anthropics/claude-plugins-official repository on GitHub, at the path `plugins/example-plugin/commands/example-command.md`.